In the worked example of job-post-builder, a hiring skill in Anthropic's Small Business plugin, the third interview round is a panel of two senior product managers, split by competency. Panelist A owns product judgment, meaning how the candidate makes tradeoffs. Panelist B owns cross-functional collaboration, meaning how the candidate works with engineering and design. Questions are pre-assigned so that the candidate isn't asked the same thing twice.